A developer building an internal dashboard for a publishing house wants one tile showing the most recent release of each Claude Plugin. His first draft downloads every version of a Plugin, sorts the results by date, and keeps the top one.

The sorting is unnecessary. The Claude Plugins API endpoint List Plugin Versions, `GET /v1/organizations/plugins/{plugin_id}/versions`, returns versions newest first, and the first item of the first page is the version that the Plugin's `latest_version_id` refers to. He can make one request without a `page` token and read the first element of the `data` array. The guarantee covers the first page only, so the top item of a later page is an older version.

The endpoint works for Claude Enterprise organizations only, not for Claude Platform (Claude Console) organizations or those with HIPAA readiness enabled.